Two logins and three enabled Google Cloud services come before any Terraform command when you build a bucket for customer-owned storage in Enterprise Frontier Safeguards (beta):

```bash
gcloud auth login
gcloud auth application-default login
gcloud services enable storage.googleapis.com --project acme-claude-storage
gcloud services enable cloudkms.googleapis.com --project acme-claude-storage
gcloud services enable iam.googleapis.com --project acme-claude-storage
```

Replace `acme-claude-storage` with your project's ID. Next come `terraform init` and `terraform apply`, the latter with `-var` settings for `project_id`, `project_number`, `organization_id`, `bucket_name` and `region`. You can copy those two commands, already filled in, from the dialog in the Claude Console. The file they act on is `customer-bucket-setup-gcs.tf`.